A hobbyist has the poller waiting on his home Linux box and wants to give the agent its first job, then find the sandbox that handles it.

The NVIDIA OpenShell sandbox quickstart for Claude Managed Agents (anthropics/claude-quickstarts) does this from the quickstart directory in a second terminal. `jq` reads the agent and environment IDs from `claude-lock.json`, which `ant apply` wrote earlier:

```sh
agent=$(jq -r '.resources["./agents/openshell-demo.md"].id' claude-lock.json)
environment=$(jq -r '.resources["./environments/self-hosted.yaml"].id' claude-lock.json)
session=$(ant beta:sessions create \
  --agent "$agent" \
  --environment-id "$environment" \
  --initial-event '{type: user.message, content: [{type: text, text: "..."}]}' \
  --transform id \
  --raw-output)
echo "$session"
```

His message goes where the `...` is. The command returns an ID of the form `sesn_...`, which he notes down because shell variables do not outlive a shell. Each session gets its own OpenShell sandbox, and a selector on the session ID finds it:

```sh
sandbox=$(openshell sandbox list --selector "session=$session" --names)
```